# Risk register: permanent losses in a self-hosted Claude Managed Agents upgrade to 0.20.0

The four risks below can destroy files or end a session for good. Each entry names the starting releases that it covers.

| Risk | Starting release | What can be lost | Control |
| --- | --- | --- | --- |
| File retention on Kubernetes | 0.17.0 or earlier | Files that a session still needs | Set `dispatcher.retentionDays` to `0` |
| Leftover volumes on Kubernetes | 0.16.0 or earlier | `/workspace` volumes of sessions that were deleted or lost in a restore | Copy the files that you need |
| Very large event history | 0.16.0 or earlier | The session | Raise `limits.max_event_read_bytes` and add server memory |
| Large MCP results | 0.16.0 or earlier | The session, after a rollback | Set `mcp.max_result_bytes` to `102400` |

**File retention.** The old release can do the deleting whenever the value is above `0`, so apply `0` to the old release before you upgrade. Make the change through Argo CD or a similar tool if you use one. If you paused an agent, leave the value at `0` until its sessions have run again.

**Leftover volumes.** The upgrade itself can delete them permanently. Make your copies while the old release is still running.

**Event history.** The risk applies to a session with hundreds of megabytes of events. As a yardstick, 10,000 turns take about 140 MB. Set the limit higher than the session's size.

**MCP results.** For agents that use MCP servers, `102400` preserves the earlier 100 KiB cap on a stored result. A larger stored result can end its session permanently once you roll back. Drop the setting only when you're sure that 0.20.0 stays and your servers have the memory for results of up to 8 MiB.